A solo developer maintains a help desk bot for a bike rental company. The model name lives in one environment variable, and the plan is to edit it on the live server to `claude-opus-5-6` and watch what happens.

The last step of the Claude Opus 5.6 migration checklist says otherwise: test in a development environment before switching production traffic. It holds for every starting model, even Claude Opus 5.5, whose thinking and tool choice settings carry over.

Changing only the model ID carries a concrete risk, because Messages API requests that work on the current model can return a 400 error on Claude Opus 5.6. A development run exposes those failures away from customers. To have Claude review the project first without changing files, the developer can use this prompt:

```text
/claude-api list what breaks moving to claude-opus-5-6. Don’t edit code.
```